**Would a plugin reload add or remove the LSP tool? (TypeScript Agent SDK)**

A reload held by `holdOnCacheImpact` (Agent SDK v0.3.268 or later) might change whether the session has the LSP tool. The `reloadPlugins()` response in the TypeScript Agent SDK answers with `"adds"` or `"removes"`. If the check had only a partial view of the pending plugin set, it uses `"may-add"` or `"may-remove"` instead, and a reload that would leave the tool alone yields `null`. The answer is found at `cache_impact.lsp_tool_change`, and it is available only when the response's `held` is `true`.